Claude Academy lets a learner move courses from a personal Claude account to their organization, on one condition: the personal account must use the same email address as the company sign-in. Once signed in with the organization, the learner can make the move from Your learning or from the course's own page. Courses cannot be moved between Claude accounts that have different email addresses.